**Will pruning stale tool output flatten my agent's turns into one blob?**

*Our support agent on the Claude API runs all afternoon, and the early lookups stop mattering. I worry that any cleanup feature will merge the whole history into a digest.*

Context editing, a beta feature of the Claude API, won't do that. It deletes stale tool results and thinking blocks from the transcript while the conversation structure stays as it was. Nothing is written in place of the cleared content, so it is simply gone. The digest you're describing is what compaction produces, and compaction is a different feature. Context editing suits your case because those early outputs are no longer relevant. On Claude Opus 5.6 and Claude Sonnet 5.6, the model gets no warning before tool results are cleared.